Telling Anthropic's use of your AWS KMS key apart from unknown use comes down to one CloudTrail field. On Claude Platform on AWS, a customer-managed key attached to an Enterprise Frontier Safeguards workspace (EFS is in beta) begins logging `Encrypt` or `Decrypt` calls once it takes effect, without a one-to-one match to requests. Set aside your own team's calls and inspect `userIdentity.invokedBy` on the rest, raising any other caller with your Anthropic account team. The expected value, permitted by your key policy, is `aws-external-anthropic.amazonaws.com`.